# The Flags section of a portfolio drift analysis

The drift-analysis template in the `portfolio-rebalance-review` skill of Claude for Financial Advisors, a plugin from Anthropic, closes its body with a section called Flags. It has six items: band breaches, cash drag, concentrated positions, style drift within an asset class, reference on file, and open data-quality items. Several of them measure the household against its reference, the yardstick named in the document's Data Note, such as an investment policy statement (IPS), an assigned model or target bands that the advisor supplied.

Band breaches concern sleeves, the segments into which an allocation is divided. Each sleeve that sits outside its band is listed with the amount by which it is outside, and the entry reads "none" when there are no breaches. Cash drag reports cash as a percentage of the household, compared with the reference's cash sleeve, together with any known reason the cash is being held.

Concentration has its own threshold, which the template calls "this review's 10%-of-household flag". A position above that level is listed with its percentage and where it is held. The entry then says whether the position is within or outside the reference, or uses the words "no stated reference on file".

Style drift within an asset class is described by what and where, or marked "none identified". The last item, open data-quality items, is written for a reviewer. It records valuation, timing or reconciliation concerns that the reviewer should know about before relying on the numbers, and it too reads "none identified" when there are none.